`federation_rule_id`, `organization_id`, `service_account_id`, and `workspace_id` are the four ID arguments that accompany `identity_token_provider` on `WorkloadIdentityCredentials` in the Anthropic Python SDK's token provider example for Idira Secure Workload Access (SWA). In the code below, `fetch_jwt_svid` is a function returning the JWT-SVID identity token from the SWA Agent.

```python
WorkloadIdentityCredentials(
    identity_token_provider=fetch_jwt_svid,
    federation_rule_id=os.environ["ANTHROPIC_FEDERATION_RULE_ID"],
    organization_id=os.environ["ANTHROPIC_ORGANIZATION_ID"],
    service_account_id=os.environ["ANTHROPIC_SERVICE_ACCOUNT_ID"],
    workspace_id=os.environ.get("ANTHROPIC_WORKSPACE_ID"),
)
```

The first three IDs are read with `os.environ[...]`. The workspace ID alone is read with `os.environ.get`.